# Threat model: risks in Claude connector sign-up and their controls

When new users sign up with Claude while adding a connector, the connector's authorization server receives a request from Claude and sends its own sign-in request to `auth.claude.com`. Signing in with Claude is a Beta Service that can change during the beta.

**A different client imitates Claude.** The `idp_hint=claude` parameter asks your server to sign the person in with Claude, but anyone can append it to a URL. It is no evidence about the person or about the OAuth client. *Control:* show your permission screen every time, listing the client's name, the host of its `redirect_uri`, and the email address of the person's account with you.

**The browser is logged in to the wrong account.** An emailed sign-in link is one way to cause this. The email address on the screen lets the person notice. *Control:* put the displayed account's ID in the allow form, and continue only if it matches the account logged in to that browser's session. If it doesn't, show the login page, or show the screen again for the logged-in account.

**Approval is forged or framed.** *Control:* make the allow button a `POST` form covered by cross-site request forgery (CSRF) protection with a session-tied token, and block other sites from framing the screen.

**The two requests blur together.** *Control:* reuse nothing from Claude's request in your sign-in request. Send the redirect URI that points to your authorization server, use as `state` the random value that Claude's request was saved under, and keep your `nonce` and code verifier under that value.

**Form contents reach the client.** A 307 redirect resends them. *Control:* use 302 or 303 after the form. Redirect to the request's `redirect_uri`, with your authorization code and Claude's `state`, only within 30 minutes of saving the request.